Requests to the Claude Messages API can be served from standard capacity or, where it is available, from priority capacity. Which of the two a given request uses is determined by a single optional field that takes either `"auto"` or `"standard_only"`. Its name is `service_tier`, and it appears at the top level of the request body:

```json
{"service_tier": "standard_only"}
```